**Q: Our Claude Code self-hosted runners are on Kubernetes. Which Pod spec field raises the process limit? I can't find one.**

No such field exists in a Pod spec. On Kubernetes the process and thread limit is `pids.max`, the file that holds a cgroup's limit, and you control it through `podPidsLimit` in the kubelet configuration of the nodes where your runners are scheduled. Threads count toward it as well as processes, and all the containers in one Pod draw from the same limit, so size it for the whole Pod and not only the runner container. Once sessions reach it, the kernel refuses new processes and threads with `EAGAIN`. Self-hosted environments, which run Claude Code cloud sessions on runners inside your network, are in public beta on Team and Enterprise plans.